# Four questions teams ask before adopting Claude structured outputs

**Where does the feature run?** Structured outputs, in which a request supplies a JSON schema for Claude's JSON response, are stable everywhere they are offered: the Claude API, Amazon Bedrock (bedrock-runtime included), Claude Platform on AWS, Claude Models on Google Cloud in both the Anthropic managed and Google managed forms, and Microsoft Foundry.

**Which model IDs qualify?** Twenty, grouped here by family:

- Fable: `claude-fable-5-2`, `claude-fable-5-1`, `claude-fable-5`
- Mythos: `claude-mythos-5-2`, `claude-mythos-5-1`, `claude-mythos-5`, `claude-mythos-preview`
- Opus: `claude-opus-5-6`, `claude-opus-5-5`, `claude-opus-5`, `claude-opus-4-8`, `claude-opus-4-7`, `claude-opus-4-6`, `claude-opus-4-5-20251101`
- Sonnet: `claude-sonnet-5-6`, `claude-sonnet-5-5`, `claude-sonnet-5`, `claude-sonnet-4-6`
- Haiku: `claude-haiku-5-5`, `claude-haiku-4-5-20251001`

**What is kept after a request?** Eligibility for zero data retention (ZDR) is qualified, and restrictions apply to Covered Models. Neither the prompts nor Claude's outputs are stored. The JSON schema alone is cached, for as long as 24 hours after it was last used. Strict tool use, enabled with `strict: true` on a tool, runs through the same grammar pipeline and falls under the same terms.

**Does our schema have to be rewritten by hand?** Often not. When a schema uses unsupported features, most SDK helpers edit it before sending. They strip constraints such as `minimum`, `maximum`, `minLength` and `maxLength`, write each stripped constraint into the description of its field, put `additionalProperties: false` on every object, and keep only the string formats on the supported list. The Java SDK is an exception and performs no such transformation.